**Q: How do I mute myself and choose a microphone or speaker in the Zoom Video SDK for Linux?**

Use `IZoomVideoSDKAudioHelper`, obtained from the root `IZoomVideoSDK` object. As the Zoom plugin's video-sdk skill in Anthropic's knowledge-work-plugins repository describes it, this helper controls the local user's own audio: mic, speaker and mute. `startAudio()` and `stopAudio()` start and stop your audio, while `muteAudio(true)` and `unmuteAudio()` mute and unmute you. For devices, `getMicList()` and `getSpeakerList()` return the lists, and `selectMic(deviceID)` and `selectSpeaker(deviceID)` pick one.

```cpp
IZoomVideoSDKAudioHelper* audio = video_sdk_obj->getAudioHelper();

audio->startAudio();
audio->muteAudio(true);
audio->unmuteAudio();

IVideoSDKVector<IZoomVideoSDKMicDevice*>* mics = audio->getMicList();
IVideoSDKVector<IZoomVideoSDKSpeakerDevice*>* speakers = audio->getSpeakerList();
audio->selectMic(deviceID);
audio->selectSpeaker(deviceID);
```